**Can Claude Code run commands in fish?**

*Q: I live in fish, so I pointed `CLAUDE_CODE_SHELL` at my fish binary. Claude Code seems to ignore it completely. Why?*

A: `CLAUDE_CODE_SHELL` chooses the shell for Bash tool commands, but it accepts only a path to a `bash` or `zsh` binary. Other shells, `fish` included, aren't supported. When the value isn't a working `bash` or `zsh` path, Claude Code disregards it and auto-detects a shell. Auto-detection takes your `$SHELL` if that points to `bash` or `zsh`. Otherwise it picks the first working `zsh`, then `bash`, found on your `PATH` and in standard install locations. To pin a specific shell, set the variable to a supported path such as `/opt/homebrew/bin/bash` before launching `claude`.